# Troubleshooting Claude Code in JetBrains IDEs: three symptoms

The Claude Code plugin for JetBrains IDEs, such as IntelliJ IDEA, PyCharm and WebStorm, runs the `claude` command-line tool and connects to it. Match what you see to one of these entries.

**The plugin is installed, but no Claude Code features appear.**
Confirm that you started Claude Code from the project's root directory. Open the IDE settings and check that the plugin is enabled. Restart the IDE completely; one restart may not be enough, so repeat it if needed. With JetBrains Remote Development, the plugin must be installed on the remote host.

**`/ide` reports "No available IDEs detected".**
The `/ide` command connects Claude Code to an IDE from an external terminal. Verify that the plugin is both installed and enabled, then restart the IDE fully. If you expected the connection to happen without typing `/ide`, check that you launched `claude` from the IDE's integrated terminal. On WSL2, the usual cause is NAT networking or Windows Firewall blocking traffic to the IDE on the Windows host. WSL1 doesn't have this problem, because it uses the host's network directly.

**Clicking the Claude icon shows "command not found".**
Run this in a terminal to verify that Claude Code is installed:

```bash
claude --version
```

Then set the path in the plugin's **Claude command** setting. WSL users enter the following as that command, substituting their distribution name for `Ubuntu`:

```text
wsl -d Ubuntu -- bash -lic "claude"
```